Two retries, the default in the Anthropic Go SDK, may be too few for one particular Claude API call even though they suit the rest of the program. The count can be raised for that call alone by adding a request option as the argument after the params. A program that wants no retries anywhere gives the same option to `anthropic.NewClient` with `0`. In both places the option is `option.WithMaxRetries()`.

```go
params := anthropic.MessageNewParams{
	Model:     anthropic.ModelClaudeOpus5_6,
	MaxTokens: 1024,
	Messages: []anthropic.MessageParam{
		anthropic.NewUserMessage(anthropic.NewTextBlock("hello")),
	},
}

// This request only
message, err := client.Messages.New(context.TODO(), params, option.WithMaxRetries(5))

// Every request from this client, retries disabled
noRetry := anthropic.NewClient(option.WithMaxRetries(0))
```